**Q: I asked Claude in a claude.ai chat to run a big export through a connector, and it's still going. How do I stop it?**

That export is an MCP task, a long-running tool call that runs as a job on the MCP (Model Context Protocol) server. Ask Claude in the same claude.ai chat or Claude Code cloud session that started it, for example `stop the export task`. You check progress the same way. In a claude.ai chat on a computer, you can also hover over the tool call that started the task and select **Stop** if it appears.

The server may still finish the job after either kind of stop, so ask Claude to check the task afterward. If it's still running, look for a way to cancel it in the server's other tools or in the service that runs it.